`input_transformations`, an array in Claude API responses, goes back to the caller whenever a library, proxy or gateway sits in the path to a model with preserved thinking. The same rule covers thinking blocks whose text is empty. Such a block is complete, since its `signature` holds the reasoning in encrypted form, and the caller is expected to send back each response's whole `content` array in order, empty-text thinking blocks included.